# Design note: what Claude Code's install and update path tolerates and refuses

Claude Code's installers and updater put up with some network trouble and refuse to continue when trust is in doubt. Four behaviors show where the line falls.

**An unreachable revocation server can be tolerated; a revoked certificate cannot.** Some networks block the lookup that checks whether a TLS certificate has been revoked. For Windows installs on such networks, curl's `--ssl-revoke-best-effort` flag lets the download proceed when the revocation server can't be reached. A certificate known to be revoked is still rejected, which matches browser behavior.

**A dropped connection is retried.** When `claude install` or `claude update` loses its connection while fetching the binary, it tries again. Versions before v2.1.202 did not: a single drop ended the download at once with the bare error `aborted`.

**An unverified release is not installed.** If `claude update` or `claude install` can't confirm that a release is genuine, it prints the message below and installs nothing. The version already on the machine keeps working.

```text
Release verification failed for Claude Code <version> (<reason>). The update was not installed.
```

**A failed background update doesn't stop the session.** When a background self-update doesn't install, the session footer shows `Auto-update failed · Run claude doctor` in red, and work can continue with no action taken. The suggested command has a limit: the `Last update attempt: failed (install_failed)` line from `claude doctor` carries a date but no cause. Running `claude update` in the shell is the way to complete the update or see why it failed.